# Code review: a half-finished move to v1 of the Claude Code GitHub Action

A pull request updates a workflow from the beta of the Claude Code GitHub Action to v1. The submitted step, without its authentication inputs, is:

```yaml
- uses: anthropics/claude-code-action@v1
  with:
    mode: <value kept from beta>
    prompt: "Fix the failing test"
    max_turns: 5
    model: claude-sonnet-5
```

**On `mode`:** Please drop this line. Removing the input is part of the upgrade, because v1 detects the mode by itself.

**On `max_turns`:** This is a CLI option, and CLI options belong in `claude_args`, the input that passes arguments to Claude Code. The flag is `--max-turns`, which limits the number of conversation turns. Keep the value of 5 so the run stays capped.

**On `model`:** This moves to `claude_args` too, as `--model claude-sonnet-5`. Be careful not to lose it along the way. With no `--model` argument, Claude Code picks the default model for your account type and for whichever Claude Code version the action installs, and that version may trail the latest release. Since this workflow named a model in beta, it should keep naming one.

**Suggested result:**

```yaml
- uses: anthropics/claude-code-action@v1
  with:
    prompt: "Fix the failing test"
    claude_args: "--max-turns 5 --model claude-sonnet-5"
```

The `uses` line and the `prompt` input are already correct for v1.